Discarding an older release of an Agent Skill as soon as its replacement ships leaves nothing to fall back on. Enterprises should keep the previous version available for that reason. Should production evaluations show the new version failing, the team returns to the last version known to be good, and does so immediately. Keeping the fallback and reverting without delay together make up the rollback plan within a Skill versioning strategy.